Three kinds of lost discounts appear in the logs of a museum audio-guide writer that retries refused requests on another model. The developer assumed that each was final and discarded the token.

All three can be repaired. The tokens come from fallback credit, a Claude Platform beta, and can be redeemed within 5 minutes of the refusal. With `fallback-credit-2026-07-01`, the `reason` in `usage.fallback_credit` names the fix:

- `body_mismatch`: a field, a message or a beta differs from the refused request. Restore it, or leave out the assistant message that the retry added.
- `variant_fields_present`: some settings aren't accepted by the fallback model. Remove the fields named in `remove_to_redeem`.
- `continuation_only`: server tools ran, and the retry didn't continue the response. Add the refused `content`.

The corrected request must be sent before the 5 minutes end. A token from a message thread is single use.